Family historians often research their ancestors in Claude before visiting a genealogy service, whose developer runs both a website and a connector in Claude. She wishes those people could join with the account they already hold, whichever door they come through.

Claude Platform has a login option for this: signing in with Claude. People use their Claude account to sign up or sign in, and Claude users become the genealogy service's users. They can begin from her connector inside Claude or from her app or website.

She should weigh its status before depending on it. Signing in with Claude is a Beta Service. During the beta, its endpoints, parameters, and behavior can change, and it might not be suitable for production use.